Someone who wants to build something and deploy it on Val Town from Claude can find a plugin for that purpose in the Claude marketplace. The listing describes it with the short line "Build and deploy on Val Town." and credits Val Town as its maker. That plugin is called Vals, and it sits among the marketplace's plugin listings on claude.com.